**Q: I heard keyless auth for the Claude API only works on the big clouds. We run our own OIDC issuer. Are we out of luck?**

You're covered. Workload Identity Federation (WIF) accepts short-lived OpenID Connect (OIDC) tokens from an identity provider (IdP) that you already operate, which can be AWS IAM, Google Cloud, or any standards-compliant OIDC issuer. Your workload presents a signed JWT from that provider and receives a short-lived Anthropic access token in return. No static secret exists for anyone to mint, store in CI, rotate, or leak.

One caution: federated authentication is only as strong as the IdP that signs the JWT, so pair WIF with the controls your provider supports, such as workload identity binding, conditional access, and audit logging.